**What should a round's proposal contain when an optimizer is searching for a cheaper Claude configuration? Ours just lists what it wants to try.**

Make it predict before it measures. For every cell, meaning each configuration tested that round, the proposal should give a point estimate and an 80% interval on score, and the same pair on cost. It should also name falsifiers: outcomes declared in advance that would kill an idea, along the lines of "if X happens, the lever is dead; say so." Once the round finishes, compare the actual results with the intervals. After a miss, shift the next round's intervals toward what was observed and widen them. Each round then corrects the optimizer's own predictions.